A nonprofit's volunteer webmaster wants the meeting page to show different text depending on where the viewer stands: no group yet, given a group but still outside it, or already inside. The Zoom Web SDK reports this through `ZoomMtg.BreakoutRoom.getCurrentBreakoutRoom`, as shown in the Breakout Rooms reference of the Zoom plugin in Anthropic's knowledge-work-plugins repository. It returns the current user's `roomId`, `name` and `attendeeStatus` in `response.result`:

```javascript
ZoomMtg.BreakoutRoom.getCurrentBreakoutRoom({
  success: (response) => {
    const { roomId, name, attendeeStatus } = response.result;
    console.log(`Current room: ${name}, Status: ${attendeeStatus}`);
  }
});
```

The `attendeeStatus` field describes the user's relation to a breakout room, one of the meeting's smaller groups, and it has three values:

- 1, UNASSIGNED: not assigned to any room.
- 2, ASSIGNED_NOT_JOIN: assigned but hasn't joined yet.
- 3, IN_BO: currently in a breakout room.

Those values match the webmaster's three messages one to one.